**An applied bucket can still fail its daily verification**

A Cloud Storage bucket that a region already applies for Claude on Google Cloud's Agent Platform is subject to a daily verification, and that verification can fail while the region's storage status reads `active`. Code that monitors buckets through the Claude API's beta Google-managed data controls should look beyond the status `type`. The results of the latest reported daily run appear in the `failed_checks` array of `BetaGoogleManagedStorageRegionActive`: one entry per failed check, or no entries after a pass.